A browser-based writing assistant streams text from the Claude API's `/v1/chat/completions` endpoint and waits for `[DONE]` before marking a draft complete. Occasionally a draft breaks off, `[DONE]` never comes, and monitoring records a healthy HTTP `200`.

The assistant charges customers through linked billing, which is in beta as part of Claude Platform OAuth. A cut like this can be the `linked_organization_billing_unavailable` error, usually caused by the customer's organization running out of credit after the reply began, though a suspension can do it too.

Because the status is already `200`, the error travels in the stream. It is the last `data:` line, holding an OpenAI error object with `billing_error` in `error.code`, and no `[DONE]` follows. The developer makes the parser look for that object and stop waiting, then asks the customer to buy credits on their Billing page or check their account.